Two different cloud platforms account for the exceptions attached to the retired Sonnet rows in the Message Batches API price table, both listed at $1.50 per million input tokens and $7.50 per million output tokens. On Claude Models on Google Cloud (Google managed), the model left out of retirement is Claude Sonnet 4. For Amazon Bedrock (bedrock-runtime), it is Claude Sonnet 4.5. Outside its own exception, each model counts as retired.